Ingrid is automating a weekly status update with the Claude Agent SDK in Python. The agent should use everything the GitHub server offers, run database queries, and post one Slack message. She wants those calls approved automatically, without opening up the remaining database and Slack tools.

The `allowed_tools` field of `ClaudeAgentOptions` (`allowedTools` in TypeScript) auto-approves MCP (Model Context Protocol) tools one by one or by wildcard:

```python
options = ClaudeAgentOptions(
    mcp_servers={
        # your servers
    },
    allowed_tools=[
        "mcp__github__*",
        "mcp__db__query",
        "mcp__slack__send_message",
    ],
)
```

The first entry ends in `*` and allows all tools from the `github` server, so Ingrid doesn't have to list each one. The second allows only `query` from the `db` server, and the third only `send_message` from the `slack` server. Wildcards and single tool names can sit together in the same list.